Code running inside a Claude sandbox with restricted network access can't call the beta IP allowlist endpoints of the Claude Admin API. The request must come from outside the sandbox, and the attempt fails with 403 `sandbox_egress_restricted`. Location matters in a second way when the organization's allowlist is turned on: a caller whose address is missing from the list is rejected too. Move the call to a listed address, or wait and retry if the range is brand new. That rejection is labeled 403 `ip_not_in_allowed_range`.